**A custom tool named `wait` versus the wait tool**

A custom tool named `wait` doesn't count as the wait tool that async tools in the Claude Messages API require. A request with running or late results still needs the real wait tool's entry in `tools`. Before adding that entry, give the custom tool another name, and rename its earlier calls in `messages` to match. The wait tool's own name is always `wait`.